**Two quick clicks with a key held down**

Farid keeps inventory in a web-based spreadsheet for a bicycle repair shop. One action in it needs two rapid left-clicks on a cell while Shift is held, and he wants his browser agent to perform it.

The `double_click` tool in the Claude Messages API's browser toolset double left-clicks at a viewport coordinate or on an element by reference. Its input is a `BrowserDoubleClickInput`:

```json
{
  "target": { "type": "ref", "ref": "ref_7" },
  "modifiers": "shift"
}
```

The `target` is a `BrowserClickTarget`, meaning either a coordinate or an element reference like the one shown. The optional `modifiers` field is a key chord held for the duration of the action, for example "shift", "ctrl+shift" or "cmd+alt". An optional `tab_id` chooses the tab to act on. Farid's example omits it, so the action defaults to the active tab.